# Decision guide: which control fits what you want to block behind a self-hosted Agent Proxy

Claude Code sessions on your runners connect to a self-hosted Agent Proxy as an HTTPS proxy. The right control depends on what you want to stop.

**One host, unreachable from both Claude's WebFetch tool and shell commands.** Block it at the proxy and hold the runners to the runner egress rule, which governs their outbound traffic. Don't depend on `deniedDomains` in Claude Code's sandbox settings alone, since that list is for sandboxed shell commands.

**The WebFetch tool itself.** Add `WebFetch` to `permissions.deny` in the managed settings that reach your sessions. Choose this when sessions shouldn't have the tool at all.

**An Anthropic host allowed by default, such as `code.claude.com`.** Claude Tag bundles decide which hosts sessions can reach, but omitting a host from all of them doesn't guarantee a block. Sessions get to some hosts without any bundle, and the default Anthropic hosts are among them, depending on your organization and the kind of session. You have two explicit blocks:

| Block | Sessions it covers |
| :- | :- |
| Blocked domain in a bundle | Sessions the bundle applies to. If another bundle allows the same host, check which entry takes precedence. |
| Request hook | Sessions with or without a bundle |

Sessions outside Slack that use a person's own claude.ai account, such as claude.ai/code sessions or cloud scheduled tasks, get a bundle's block when that bundle's **Everywhere** switch is on.

**GitHub.** There are limits to what blocking GitHub's hosts at the proxy achieves. An administrator who wants sessions kept away from GitHub should check those limits first.